A DevOps engineer needs Claude Code to run in a CI pipeline against his company's Google Cloud project, where nobody is present to step through a login wizard. Manual setup with environment variables connects Claude Code to Google Cloud's Agent Platform (formerly Vertex AI). In Bash or Zsh, with his real project ID substituted:

```bash
export CLAUDE_CODE_USE_VERTEX=1
export CLOUD_ML_REGION=global
export ANTHROPIC_VERTEX_PROJECT_ID=YOUR-PROJECT-ID
```

The PowerShell equivalent is:

```powershell
$env:CLAUDE_CODE_USE_VERTEX = "1"
$env:CLOUD_ML_REGION = "global"
$env:ANTHROPIC_VERTEX_PROJECT_ID = "YOUR-PROJECT-ID"
```

The first variable enables the integration, the second sets the location, and the third names the project. If traffic has to go through a gateway or custom endpoint, the optional `ANTHROPIC_VERTEX_BASE_URL` overrides the endpoint URL and takes a value in the form `https://aiplatform.googleapis.com/v1`.